The Claude app reaches a remote MCP server at a public HTTPS URL with no port number, while a server built with the MCP Python SDK listens on port 8000 by default. Something has to handle HTTPS and forward every request to the server's port. That is the job of the hosting service where you deploy the code, so choose one that handles HTTPS and enter 8000 as the port in its settings.